The self-hosted Agent Proxy for Claude Code is a program for Linux. An organization installs and runs it within its own network, where it sits in the path between self-hosted Claude Code sessions and the services that those sessions call. Anthropic announced it as a beta on December 18, 2026.